Safety evaluation results for Claude Sonnet 5.5, the legacy Sonnet model with API ID `claude-sonnet-5-5`, are published by Anthropic in a dedicated document. An engineer comparing models who wants to read those evaluations should look on Anthropic's main website, anthropic.com. The document is the model's system card, and it can be opened at https://www.anthropic.com/document/claude-sonnet-5-5-system-card.